**My mod's authenticated request fails after a redirect**

*In my Claude Code mod I set an `Authorization` header on `$.http.fetch`. It works against one URL but fails on another that redirects to a different host. Aren't headers carried along?*

Only some are. `$.http.fetch`, the network call in the mods API, follows a maximum of five redirects. When a redirect points to a different origin, just four of the request headers you set survive: `accept`, `accept-language`, `content-type`, and `user-agent`. Everything else is dropped, and that includes `Authorization`. So the request arriving at the second host no longer carries your credential, which can make it fail. The same can happen with any other header outside those four that the request depends on.